**Q: What architectures work when a Claude Managed Agents agent can't avoid both consuming outsider-written text and changing things?**

Three designs are recommended for Claude Managed Agents (beta):

1. **Split reading from acting.** Within one multiagent session, a lead agent assigns tasks to a fetcher, which reads the web, and a writer, which changes files or records. These agents share the sandbox, files and vault credentials, so only tools and conversations are separated.
2. **One narrow custom tool.** Your application runs it, checks its input and holds the credential. A support agent reading tickets can use a single `lookup_order` tool this way.
3. **Human approval.** Set the powerful tool's permission policy to `always_ask`, and a person approves every call.